Three abilities were required of the AI model that would serve customers at the ticket marketplace StubHub, as its Engineering Org Chief of Staff Timothy Addison listed them: understanding complex requests, pulling the right information from internal systems instantly, and delivering resolutions equal in quality to those of human agents. Anthropic's case study reports that the model set apart in StubHub's testing, through its grasp of nuanced customer intent and real-time retrieval of internal policies and context, was Claude, with no version named.